`/market-trends`, a slash command in the research-agent demo from anthropics/claude-agent-sdk-demos, has a framework part headed "Emerging Trends (Top 5-7)". For every trend on that list, the prompt poses the same five items:

- What is it?
- Why is it happening now?
- Who is driving it?
- What's the evidence?
- Projected impact

This is the second of the seven parts in the command's Trend Analysis Framework.